Leaving one parameter out is a simple way for a Model Context Protocol (MCP) server to stay clear of two deprecated sampling values, `"thisServer"` and `"allServers"`. The default, `"none"`, then applies. SEP-2596 deprecated the pair, whose removal will come no later than that of Sampling, deprecated in protocol version `2026-07-28`. Avoiding them is a **SHOULD**, and sending them to a client that has not declared `sampling.context` is a **SHOULD NOT**. The parameter in question is `includeContext`.